**Projects v2 and other GraphQL-only GitHub APIs in Claude Code cloud sessions**

GitHub APIs offered only in GraphQL, Projects v2 among them, are out of Claude's reach through the proxy that carries GitHub traffic for Anthropic-hosted Claude Code cloud sessions. Supplying different credentials changes nothing: a session where you set your own `GH_TOKEN` still gets a 403 from a GraphQL request. The cause is the GitHub proxy's GraphQL restriction, which holds for each request that passes through it, whatever credentials are attached.